Two request settings, `strict: true` and `output_config.format`, have to be taken out when Claude Fable 5.2 or Claude Mythos 5.2 is called from an organization that uses customer-managed encryption keys (CMEK). They belong to structured outputs, the feature that includes both strict tool use and JSON outputs, and neither model offers it under CMEK. Claude Fable 5.1 has the same limitation. With the settings gone, check the model's output in your own code.